**Do I have to start clangd by hand each time after installing the Clangd LSP plugin?**

You don't. After the Clangd LSP plugin is installed in Claude Code, the clangd language server activates automatically when you open C or C++ files. Opening something like a .c, .cpp or .h file is enough to bring it up. One condition applies: the plugin requires clangd, the official LLVM/Clang language server, to be installed on your system, so automatic activation depends on that program being present. On Ubuntu or Debian, for example, you would first run `apt install clangd`.